Friday triage at a language-learning app lasts thirty minutes. The team's code reviewer, built on Claude Opus 4.8, has been told to report every issue it finds, and it returns a long flat list in which a crash sits beside a doubtful edge case. One developer suggests asking it to keep only the serious items again.

That would put real bugs at risk of going unreported, since Claude Opus 4.8 might faithfully omit whatever falls below a stated bar. A better fix keeps the coverage-first prompt and has the model label its findings instead of dropping them:

```text
For each finding, include your confidence level and an estimated severity so a downstream filter can rank them.
```

With both labels attached, the team's own script can sort the list and put confident, severe findings at the top, while the remainder stays on record.